Release automation in anthropic-sdk-ruby, the repository of the `anthropic` Ruby gem, writes five things, according to the repository's CLAUDE.md contributor guide. They are `lib/anthropic/version.rb`, `.release-please-manifest.json`, the gem's own entry in `Gemfile.lock`, the version block in `README.md`, and `CHANGELOG.md`. For two of these only part of the file is named: the gem's own entry in the lockfile and the version block of the README.